`{"type": "self"}` is a roster entry in a Claude Managed Agents (beta) multiagent configuration that refers to the coordinator agent itself. The roster is the list of agents that a coordinator may delegate to, and it sits inside the agent's `multiagent` block. A roster holding only `{"type": "self"}` is the smallest useful one, and it is the recommended first step. Cheaper worker agents are added afterward.

```python
multiagent={"type": "multiagent_20261001",
            "subagents": {"type": "enabled", "predefined_agents": [{"type": "self"}]},
            "workflows": {"type": "enabled"}}
```